**Q: Any concrete example of Claude Code saving time at Delivery Hero?**

The Claude case study on Delivery Hero gives one from user interface work. A Delivery Hero team used Claude Code to overhaul a design system across 100 UI components. According to the case study, the task would have taken an engineer at least a week, and Claude Code finished it in minutes. At Delivery Hero, Claude Code supports engineers in exploratory work such as experimenting with design approaches, while Herogen, the company's autonomous software delivery agent, is designed for autonomous task completion on existing code.